The cheapest caching choice in three pause schedules of Anthropic's 20-issue triage job on Claude Fable 5.1 was a 5-minute prompt cache held warm by `max_tokens: 0` calls every 4 minutes, the keep-alive setting. Without pauses it averaged $2.29 per session, against $2.42 for the plain 5-minute cache and $3.09 for the 1-hour cache. Pausing 10% of turns gave $2.36, against $4.50 and $2.96 respectively. A 6-minute wait on every turn gave $2.62, while the plain 5-minute cache reached $22.89 and the 1-hour cache $3.01.